A seller who wants grounded guidance on competitors, on positioning, on handling objections, on win/loss, on buyer feedback or on deals is the user that one Claude marketplace plugin is aimed at. According to its listing, the plugin supplies this competitive research and comes with a connection to Klue's MCP. The plugin is Klue, made by Klue.